**The Anthropic API as the provider for Claude Desktop on 3P**

The Anthropic API, also called the Claude API, is one of the inference providers that a customer can configure for Claude Desktop on third-party (3P) mode. With this choice, inference billing and data terms both fall under the customer's Anthropic agreement. Anthropic processes the conversation data under that same agreement.